**Q: A developer set `MCP_TOOL_TIMEOUT` on her machine, but her Code sessions in Claude Desktop on 3P ignore it. Why?**

Most likely your deployment sets `mcpToolTimeoutSec`. That Claude Desktop on 3P key defines the per-call timeout for MCP tools, and it applies to Code sessions as well. When both are present, `mcpToolTimeoutSec` takes precedence over an `MCP_TOOL_TIMEOUT` value set by the user. It is an always-applied key, passed directly to the Claude Code process on every Code session, so her own Claude Code settings can't replace it. If her MCP tool calls need a different limit, the value to change is `mcpToolTimeoutSec` in the Claude Desktop configuration.